**Q: My Claude Code allowlist already has URL entries and command entries. I added `{ "serverName": "internal-tool" }` and nothing changed. What am I missing?**

In that list the name entry can never match. Claude Code accepts a `serverName` match for a remote (HTTP or SSE) server only when `allowedMcpServers` has no `serverUrl` entries, and for a stdio server only when it has no `serverCommand` entries. Your list contains both kinds, so both transport types already have stricter entries and the name is never counted.

To allow `internal-tool`, describe it by transport. Add a `serverUrl` entry if it's a remote server, or a `serverCommand` entry with its exact command and arguments if it's a stdio server.